A recruiting product sends a Claude Managed Agents (beta) agent a large pile of job postings to normalize. Its first client counts a background job as over at the first error event, so the dashboard's tally drifts.

These jobs are dynamic workflow runs, multi-piece work that the agent starts in a session. The client opens the event stream first, then sends the `user.message`. It tracks each run from `workflow_run.created` to `workflow_run.status_ended`. A `workflow_run.error` is not the end of a run, so it leaves the tally alone. In the Python SDK, where `task` is the request text, the tracking part looks like this:

```python
open_runs: set[str] = set()
with client.beta.sessions.events.stream(session.id) as stream:
    client.beta.sessions.events.send(
        session.id,
        events=[{"type": "user.message", "content": [{"type": "text", "text": task}]}],
    )
    for event in stream:
        match event.type:
            case "workflow_run.created":
                open_runs.add(event.workflow_run_id)
            case "workflow_run.status_ended":
                open_runs.discard(event.workflow_run_id)
```